Plain dictionaries describe skills in Python code for Claude Managed Agents (beta). Write one dict for Anthropic's Excel skill and another for a skill that your organization created with the Skills API, collect them in a list, and hand the list to the Python SDK's agent creation call as `skills`:

```python
agent_skills = [
    {"type": "anthropic", "skill_id": "xlsx"},
    {"type": "custom", "skill_id": "skill_abc123", "version": "latest"},
]

agent = client.beta.agents.create(
    name="Financial Agent",
    model="claude-opus-5-6",
    system="You are a financial analysis agent.",
    skills=agent_skills,
)
```